The Claude Rust SDK is not limited to the Claude API. At its public beta launch on December 16, 2026, it also worked with Amazon Bedrock, Claude Platform on AWS, Microsoft Foundry, and Claude Models on Google Cloud in both the Anthropic managed and Google managed forms. For authentication, the Rust SDK accepts an API key, Workload Identity Federation, or a profile from the `ant` CLI.